**Three caveats for a Sonnet 5.5 decision memo**

Writing a memo to justify Claude Sonnet 5.5 for a pet-grooming salon's booking assistant, a developer cites Anthropic's cost-and-intelligence guide and is asked how the costs were worked out.

For the Claude Sonnet 5.5 runs of September 24, 2026, Anthropic took each run's recorded token counts and applied these rates per million tokens:

```text
input        $2 USD
output       $10 USD
cache read   $0.10 USD
```

A cache read is context served from the prompt cache. The $0.10 is Claude Sonnet 5.5's current price for it, used in place of the $0.20 launch price.

Two more details belong in the memo. The runs used a pre-release build of Claude Sonnet 5.5. And no attempt was answered by a fallback model, so the results come from that build alone.